**Worked example: tracing gross margin through the appendix**

Suppose a reader of an earnings preview built from report-template.md, the HTML template of the S&P Global plugin's earnings-preview-beta skill, wants to know where a gross margin percentage came from. Figures in the report are wrapped in links of the form `<a href="#ref-N" class="data-ref">`, and clicking one jumps to numbered entry N in the appendix. According to the appendix's own introduction, every claim in the report is linked this way. Entries sit in a four-column table (Ref, Fact, Value, Source & Derivation) under group headings such as Quarterly Financials and Valuation.

Gross margin is entry 4 in the template. Because it is derived, its row shows a formula whose inputs are themselves links, followed by the label "S&P Capital IQ (calculated)":

```html
<span class="formula"><a href="#ref-3" class="data-ref">Gross Profit $XX.XB</a> / <a href="#ref-1" class="data-ref">Revenue $XX.XB</a> = XX.X%</span><br>
<span class="src-label">S&P Capital IQ</span> (calculated)
```

Following the link to entry 1 leads to revenue, a raw quarterly figure. Its row credits S&P Capital IQ and records the exact data call:

```
get_financial_line_item_from_identifiers(identifier='[TICKER]', line_item='revenue', period_type='quarterly', period='[Q# FY####]')
```

Entry 3, gross profit, uses the same call with `line_item='gross_profit'`, and entry 2 uses `diluted_eps`. Entry 5, year-over-year revenue growth, is another derived row: the difference between two quarters' revenue divided by the comparison quarter's revenue, with each input linked to its own entry.